The answer is already in the help center, yet a support analyst at a file-sharing service keeps receiving tickets about it. Customers type their problem into the search box and the right page never appears.

The `/kb-article` skill in Anthropic's customer-support plugin treats this as a writing problem. It states that "Articles are useless if customers can't find them" and says to optimize every article for search. When Claude drafts an article, the skill has it apply four practices: a customer-language title, a plain-language opening sentence, exact error messages, and common synonyms. Exact error text matters because customers copy-paste it into search. Customer language means "can't log in" rather than "authentication failure," and synonyms include pairs like "export/download." A troubleshooting article can open with the skill's formula: "If you're seeing [symptom], this article explains how to fix it." The analyst can revise the page along those lines.